# How to give a gateway alias the controls of a Claude model

In Claude Desktop on third-party (3P), the model picker shows no **Effort** control for a model ID that names no specific Claude model, such as a gateway routing alias, so users can't change how much thinking that model does. The `behavesAs` field fixes this in Claude Desktop 4.29.0 or later.

1. Find out which Claude model the alias routes to.
2. Look for a model version inside the alias. If it has one, `behavesAs` must name that same model, because sessions treat both `acme-claude-sonnet-4-6` and `acme-claude-sonnet-4.6` as Claude Sonnet 4.6 whatever `behavesAs` says. (Versions before 4.16336.0 misread the dotted form, so use hyphens until all devices are updated.) For an alias that routes to a different model, use an ID without a version.
3. Set `behavesAs` on the alias's `inferenceModels` entry, or enter the model's ID in the **Claude model behind this ID** field of the in-app configuration window.

```json
{
  "inferenceModels": [
    {
      "name": "acme-claude-sonnet",
      "behavesAs": "claude-sonnet-5"
    }
  ]
}
```

4. Verify the value. Go to **Help > Troubleshooting > Generate Diagnostic Report**, click **Export to file**, and open the saved `.zip` file. In `model-selection.txt`, the text `(the picker offers that model's options)` on the entry's `behavesAs` line confirms that the picker uses it.

The picker now lists `acme-claude-sonnet` with Claude Sonnet 5's effort levels in the Claude and Code tabs, plus its **Thinking** switch in the Claude tab. The alias begins at Claude Sonnet 5's recommended level, and the keys `defaultModelEffort` (the default model's starting level) and `maxEffort` (the per-model cap) continue to apply. Your provider still receives the `name` value. Through an LLM gateway, sessions also assume Claude Sonnet 5's context window.